**How to adjust your settings after updating to Claude Code 2.1.287**

Four changes in Claude Code 2.1.287 come with a setting or a follow-up step.

**1. Reconnect an MCP server that stopped connecting.** The release added URL prompts from MCP servers on the 2025-11-25 protocol, which a server can use, for example, to have you sign in. If a server no longer connects after the update, add this to its MCP config entry:

```json
"bareElicitationCapability": true
```

**2. Decide whether to keep a 200K context window.** On Bedrock, Vertex, Foundry and the Claude apps gateway, Opus 4.7+ and Fable were changed to use a 1M context window by default, with no `[1m]` suffix. To stay at 200K, set:

```
CLAUDE_CODE_DISABLE_1M_CONTEXT=1
```

**3. Extend your telemetry rules to a new field.** The OpenTelemetry `user_prompt` event gained `prompt_text`, a copy of `prompt` meant for backends that nest dotted keys. Wherever you drop or mask `prompt`, drop or mask `prompt_text` as well.

**4. Restore the screen reader pause if you relied on it.** Screen reader mode used to pause with the cursor at the start of a line before writing it. As of 2.1.287 it writes new or changed lines without that pause. This setting brings the pause back:

```
CLAUDE_AX_PREPARK_MS=50
```

Each step is conditional. Step 1 is needed only for a server that fails to connect, step 3 only where `prompt` is already dropped or masked, and steps 2 and 4 only if you prefer the earlier behavior.